**Restricting Amazon Bedrock session events to a time window**

When only part of a Managed Agents session's timeline matters, the beta Amazon Bedrock endpoint `GET /anthropic/v1/sessions/{session_id}/events` can bound the results by time. The bound is tested against `processed_at` on each event, even though the parameter names begin with `created_at`. To include an event that falls exactly on the boundary, send `created_at[gte]` for the start or `created_at[lte]` for the end. To leave boundary events out, send `created_at[gt]` or `created_at[lt]`. All four take a date-time string.